`Blocked by auto mode` is the prompt that Claude Code shows when Claude stops because auto mode refused an action. Auto mode replaces routine permission prompts with a classifier that checks tool calls. If the refused action is one you intended, allow it from this prompt, and Claude can retry it. For a shell command, picking **Always allow** does more than clear the single attempt: Claude Code can also add a permission rule for that exact command.